Claude Mythos 5.2 catches more vulnerabilities than Anthropic's previous models, Anthropic said on November 30, 2026. The company also said that Mythos 5.2 is better at reproducing vulnerabilities and at fixing them. Anthropic made these claims while announcing that the model was available to verified organizations through Amazon Bedrock in AWS GovCloud (US).